**New admin here, staring at a high-risk session. Is there a standard way to work through it?**

*I took over our self-hosted Claude Managed Agents setup last week, and a flag just landed on me.*

Yes, the investigation has four stages. Start by opening the findings that risk detection produced for the agent. Next, read the finding and check the evidence behind it. Third, apply the fix that the finding recommends. Last, update the agent's existing sessions, because they keep the tools they started with. The aim is to learn what happened and prevent a repeat. As a typical case, picture a support triage agent whose session was rated high-risk because the agent acted on instructions that someone had hidden inside a ticket.